To learn what one person and a coding agent could accomplish together, a South African bank limited a rebuild to a single engineer working with Claude Code. The system chosen was internet banking, the bank's second digital channel after its app, which had gone unfixed year after year because the people were never found. Capitec ran the project as one of six experiments with AI.